**Briefing Claude like a partner who joins mid-case**

Supplying the chronology, the key excerpts and the themes of a case, just as one would for a partner arriving partway through, was what one user credited as the breakthrough in working with Claude. With almost no coding experience, that person had built a litigation platform on Claude for a real trial and called the work product "far beyond what I would've done on my own — probably ever." The account appears on Anthropic's Claude for legal teams page.